The team behind a language-tutoring app evaluates two Claude-based configurations. One looks slower, and the month's bill suggests more calls than the results file has rows. Nobody can say how many requests were repeated after 429 or 529 errors, since the script retries quietly and saves only the final answer.

An eval runner for a Claude API application should record the attempt count on every result row. That one value solves both puzzles. Retries can be excluded from latency, so the variant that happened to hit more transient errors does not look slower; model latency should time only the final successful request. And the gap between attempts run and attempts scored becomes visible in the data itself, where otherwise it would show only on the bill.

Recording goes together with the retry policy: back off with jitter, cap the attempts, and note per row how many were used.